**First project with Claude Managed Agents, and honestly I can't tell whether to run the sandbox myself or let Anthropic do it. Which should I pick?**

Begin with a cloud environment. It is the default in Claude Managed Agents (beta) and the recommended starting point if you're new or undecided; the quickstart uses one too. Anthropic runs an isolated container for each session with common languages and tools preinstalled, which leaves you with nothing to host.

The other option, a self-hosted sandbox, has you run the agent's workspace on your own machines and operate the hosts behind it. The test for choosing it is narrow: pick it only when the agent's tools must run on infrastructure you control.